A tech lead has inherited a Vaadin codebase full of hand-written helpers, and he suspects that some of them duplicate things the framework already offers. He wants a list of such places, but he doesn't want any file changed before the team has discussed it. The `vaadin-usage-review` skill, one of those in the Vaadin Skills plugin for Claude, suits both conditions. It reviews Vaadin code for custom workarounds where an official Vaadin API or component already exists, and it reports what it finds without editing anything. The code stays as it was, and the outcome is a report. The skill is meant for requests to review, audit or check Vaadin code, so with the plugin added he can ask Claude to audit the project for such workarounds.